**Reference: tools listed for TestChimp MCP, grouped by name**

The Claude marketplace listing for TestChimp MCP, a QA platform for coding agents, names its tools in alphabetical order. Sorting them by what their names refer to makes the set easier to remember. The groups below follow the tool names.

| Group | Tools |
|---|---|
| Creating items | `create-issue`, `create-test-scenario`, `create-user-story` |
| Issues, executions, API operations and performance | `get-issue-details`, `fetch-execution-report`, `get-execution-history`, `get-api-operation-detail`, `compare-perf-to-baseline` |
| Ephemeral environments | `get-ephemeral-environment-status`, `destroy-ephemeral-environment` |
| Configuration, mappings and logs | `get-eaas-config`, `get-branch-specific-endpoint-config`, `get-git-folder-mapping`, `get-bunnyshell-workflow-job-logs` |
| Bots | `ack-bot-events`, `get-bot-compat`, `get-bot-credentials`, `get-bot-profile` |
| Meetings | `get-meeting-set`, `get-meeting-transcript` |
| Other | `approve-agentwatch-pairing`, `get-manual-session-details`, `get-batch-view-url`, `get-last-run-workflow-detail` |

Most of these TestChimp MCP tool names begin with `get-`. The exceptions are the three `create-` tools, plus `ack-bot-events`, `approve-agentwatch-pairing`, `compare-perf-to-baseline`, `destroy-ephemeral-environment` and `fetch-execution-report`.

Some subjects appear in more than one tool. Issues have both `create-issue` and `get-issue-details`. Ephemeral environments have one tool with "status" in its name and another with "destroy." Test executions show up in `fetch-execution-report` and `get-execution-history`, and the word "workflow" occurs in both `get-last-run-workflow-detail` and `get-bunnyshell-workflow-job-logs`. The prefix shared by the two meeting tools is `get-meeting-`, while three of the four bot tools start with `get-bot-`.